The most recent text block is the resume point for an interrupted Claude Messages API stream. A message can hold multiple content blocks of different types, including `text`, `tool_use` and `thinking`, and recovery code has to tell them apart. Of these three, only `text` supports partial recovery. A tool use block or thinking block that was still arriving when the stream failed cannot be recovered from its fragment. For streams with structured outputs or strict tools there is no resume point, and the request is sent again.